Output from the Anthropic CLI (`ant`), the shell tool for the Claude API, can be indented JSON, YAML, an interactive terminal browser, or one of several other forms. Indented JSON is what the default value, `auto`, gives, and the interactive TUI is called `explore`. The remaining choices are `json`, `jsonl`, `yaml`, `pretty` and `raw`. All seven are values of one global flag, `--format`, used as in `ant beta:agents list --format jsonl`.